**Q: The AI-assisted line at the top of my draft from Anthropic's law school clinic plugin is a disclosure for the client, so I leave it on the letter, correct?**

No. In the Claude for Law School Clinics plugin (`legal-clinic` in Anthropic's claude-for-legal repository), that line is a review label and is not part of client-facing content. It is the baseline label applied to every output, and it reads:

```
[AI-ASSISTED DRAFT — requires student analysis and attorney review]
```

Its job is to tell the people inside the clinic that the draft still needs a student's analysis and an attorney's review. The README says to strip it before anything goes out.